**What IP allowlisting does not cover**

IP allowlisting (beta) covers the requests your organization sends, not the agents in Claude Managed Agents (beta). A session in a cloud environment has no address to add, even when a scheduled deployment starts it, so you still need to limit the agent's network. Do not rely on the allowlist to contain an agent that holds a Claude API key or a Claude API access token. Keep both away from the agent, even in a vault.